Kenji automates research tasks in Cowork cloud sessions. His script approved a pending action and, in the same reply, switched the session to a different permission mode so later steps would behave differently. One day the action still went through, yet the mode stayed where it was.

His script is a `PermissionRequest` hook, and the mode switch is a `setMode` update included in the hook's allow. Claude Code 2.1.300 (October 14, 2026) changed how Cowork cloud sessions treat this: a `setMode` update in a hook's allow is ignored. The rest of the approval still applies, which is why Kenji's action ran.

Nothing is broken in his hook's approval logic. In Cowork cloud sessions, he should stop relying on `setMode` inside a `PermissionRequest` allow to change the mode.